The founder of a crossword-clue generator keeps two browser tabs pinned: `platform.claude.com/spending/api-usage`, the Usage page of the Claude Console, and `platform.claude.com/spending/cost`, the Cost page. They answer quick questions, but she now wants to join the history with her own signup data in a notebook.

Code can fetch similar data. The Usage and Cost API gives programmatic, granular access to an organization's historical API usage and cost, which allows deeper analysis than the Console offers. Usage comes from `/v1/organizations/usage_report/messages` and cost from `/v1/organizations/cost_report`, and both need Admin API credentials. The API is legacy and supported for Claude Console organizations. Because her notebook is a new integration, the Usage and Cost Analytics API is the recommended choice; it is in beta and has more grouping and filtering dimensions.